With an issuer of `https://agents.example.com`, the discovery document for agent tokens from a self-hosted Claude Managed Agents server lists the key set at `https://agents.example.com/.well-known/jwks.json`. No extra setting is needed as long as the keys are served there. If they are served from outside the issuer URL, put that location in `agent_identity.jwks_uri` (`CMA_AGENT_IDENTITY__JWKS_URI`) and pass it to `export-issuer` as well. After each key change, refresh the key set wherever your keys are served.